Rather than keep asking developers to email their terminal logs, an engineering manager at an e-bike manufacturer wants a central way to review how the team has worked with Claude on their own computers.

The Compliance API provides local session transcripts, which come from sessions on users' machines, in apps such as Cowork and Claude Code. They are stored for 6 years by default. If the organization sets a finite custom conversation retention period, on the Data and privacy page under **Organization settings** in claude.ai, the transcripts are stored for that period instead.

Some sessions will be missing. The Compliance API does not capture local sessions for which zero data retention (ZDR) is in effect. A different rule also applies to organizations with HIPAA readiness enabled: only Cowork and Claude Code local sessions are captured, and their transcripts are stored for 30 days.